**Q: So a yellow finding from `ip-clause-review` is something I can concede at the end of a negotiation, and green isn't worth fighting over. Have I got that right?**

You have. On the severity scale of the `ip-clause-review` skill in Anthropic's claude-for-legal `ip-legal` plugin, 🟡 Medium means push in the first round but accept if it's the last open item. The examples given are cosmetic but imprecise language and survival periods shorter than standard. Medium items should still be raised early, and the concession comes only once everything else is closed. 🟢 Low means "Note it, don't spend capital." It covers a stylistic deviation that doesn't change the IP allocation. Both levels sit below 🟠 High and 🔴 Critical in the per-clause risk ratings Claude assigns.